Getting the Claude API to summarize a tool runner conversation at a token threshold takes two settings, and the beta SDK runner supplies neither for you. First, pass the `compact-2026-01-12` beta when you create the runner, as it isn't added automatically. Second, set the `context_management` request parameter so that its `edits` array contains an entry whose type is `compact_20260112`.

```json
{
  "context_management": {
    "edits": [{"type": "compact_20260112"}]
  }
}
```